Keeping a way back to an older verifier for the beta Access Transparency log costs one file copy, and the timing of the copy matters. It has to be made before the newer release's first run. After the newer release has saved its progress, handing that file to an older release makes each event still awaiting a checkpoint (a signed statement covering the log's entries) show up as a verification failure. The file to copy is the one named by `axt-verify`'s `--state` flag, and the older release gets the copy.